# Incident write-up: an export job reported files as missing

*An illustrative review of a nightly job that exports project files from a Claude Enterprise organization through the Compliance API.*

**What happened.** The job cached file IDs from its first run and reused them on later nights. Several downloads returned 404, and the job labeled those files as deleted. The files were still present in their projects.

**Cause.** Every affected project had `is_coordinated` set to `true`, which marks the new projects experience (`false` marks a classic project). The job had ignored that field because both kinds come back in one list with the same fields. In the new projects experience, saving a file assigns it a new ID and the old ID answers 404. Users had simply edited the files.

**Fix.** On a 404 for such a project, the job now lists attachments again to learn the current IDs:

```bash
curl --fail-with-body -sS -G \
  "https://api.anthropic.com/v1/compliance/apps/projects/$PROJECT_ID/attachments" \
  -H "x-api-key: $ANTHROPIC_COMPLIANCE_ACCESS_KEY" \
  -H "anthropic-version: 2026-10-21" \
  --data-urlencode "page=$NEXT_PAGE"
```

The first request omits `page`. Each response holds `data`, `has_more`, and `next_page`, and the job feeds `next_page` into `page` until `has_more` is `false`. It draws no conclusion about a file before the final page.

**A second gap.** The job detected user-deleted projects only by looking for `deleted_at`. That works for classic projects, which remain in the list with the field set. When a user deletes a project in the new projects experience, the API stops returning both the project and its files, and the project's sessions are deleted along with it. The job now also compares each night's complete project list with the previous one.